Two situations call for naming the deprecated SSE (Server-Sent Events) transport explicitly when adding a Model Context Protocol (MCP) server to Claude Code. One is running a version older than v2.1.265, where the automatic HTTP-to-SSE switch isn't available. The other is wanting a direct SSE connection. In both cases the form is `claude mcp add --transport sse <name> <url>`. This example adds a server called `private-api` and sends an API key as a header:

```bash
claude mcp add --transport sse private-api https://api.company.com/sse \
  --header "X-API-Key: your-key-here"
```